Late one afternoon, a billing clerk at a minor injury clinic submits a visit note and gets no diagnosis codes back. The assistant has stopped and is asking for its lookup connection, which is unavailable. He wonders why it can't just supply the codes it probably knows.

This is intended behavior in the ICD-10-CM Coding Skill, part of the Claude for Healthcare plugin. The skill confirms every code through the bundled ICD-10 Codes connector, which provides its lookup tools. If that connector is unavailable, the skill stops and asks for it rather than coding from memory.

The skill's README gives the reason: "unverified recall is the main source of stale-code-set errors." A remembered code may predate a change to the code set. The clerk's way forward is to get the ICD-10 Codes connector available again so that the note can be coded with verified lookups.